**Q: Can Claude Code run a command whenever my `.env` file changes? Sometimes Claude edits it, sometimes I do, and sometimes a script rewrites it.**

Use a `FileChanged` hook. It runs when a specific file changes on disk, whatever wrote it, so all three of your cases are covered. A hook on tool calls with an `Edit|Write` matcher would catch only the changes Claude makes through those two tools.

The matcher, the field that filters when a hook fires, works differently on this event. For `FileChanged` it lists the literal filenames to watch instead of tool names. To watch both `.envrc` and `.env`, set it like this:

```json
"matcher": ".envrc|.env"
```

Add `FileChanged` as an event key inside the `hooks` object of your Claude Code settings file.